**Programmatic tool calling round trip in Go**

Programmatic tool calling, enabled by `AllowedCallers` on a custom tool declared beside `CodeExecutionTool20260120Param`, surfaces a pending call as a `ToolUseBlock` in the Claude API response. The Go program then sends a second request with two constraints. Its `Container` must carry the container id, or the API rejects the request. Its user message must be made up of `tool_result` blocks and nothing else.

```go
Container: anthropic.MessageCreateParamsContainerUnion{
    OfString: anthropic.String(id),
},
```